**Q: I've been asked to review a `single-loop/PLAN.md` that came out of a single-agent-loop-kit audit. I'm new to this. What should I expect to see filled in?**

Six parts are written during the audit step of Anthropic's single-agent-loop-kit:

- **Verdicts**: one line per agent, with the reason and the evidence.
- **Glue**: the code that goes away as subagents fold into the main agent.
- **Prompt notes**: what Claude noted while reading each prompt.
- **Worklist**: the ordered checkboxes of changes.
- **Open questions for owners**: matters such as conflicting rules or unclear ownership.
- **Left as it is, and why**: the rows with the verdict `keep`, meaning the full handoff to that subagent stays.

"Evals" and "Changes" are filled in later, so they are not expected yet.